**Request more for a group's shared budget**

**Request more**, the Claude Desktop button for asking a Claude apps gateway's admins for more spend, also covers group budgets in version 20.12914.0 or later. A user can click it when the shared budget of their group is used up, provided that the gateway's version supports this. Admins need 20.12914.0 or later as well. An earlier version presents the request as one for the user's own limit, and raising that limit doesn't help.